**Q: Our app layers its config: included files, conditional blocks, reloads, later values replacing earlier ones. Does the Claude Security plugin's audit take any of that into account, or does it only look at individual options?**

It accounts for all of those. During its inventory step, the Configuration Interaction Audit in the Claude Security plugin for Claude Code has Claude record the resolution order of the configuration: precedence across sources, last-write-wins rules, includes, conditional configuration blocks and reload semantics. This matters to the analysis because every path by which a security-relevant setting is silently overridden by a later or higher-precedence source counts as an interaction site.